A security analyst named Tomás is reviewing an editor that can set up a tool server on the user's laptop from a single link. He asks which Model Context Protocol (MCP) document covers this danger and what gap it was written to close.

SEP-1024, an MCP proposal created on 2025-07-22, targets exactly this case: vulnerabilities in MCP clients that support one-click installation of local MCP servers. When it was written, the MCP specification had no explicit security requirements for installation flows on the client side. A malicious actor could therefore craft an MCP server configuration, deliver it through a link or through social engineering, and get arbitrary commands executed on the victim's system. Tomás can cite SEP-1024 for that threat description, and check the current MCP specification for the authoritative requirements, since the SEP is a historical record.